**I asked Claude about the weather in Paris with my `get_weather` tool attached, and got no forecast. Did the call fail?**

If the response contains a `tool_use` block, you're halfway through. Over raw HTTP, a tool call on the Claude Messages API is a round trip of two requests. The first sends `tools` and the user's question. A `tool_use` block in the reply is Claude asking for the tool:

```json
{"type": "tool_use", "id": "toolu_abc123", "name": "get_weather", "input": {"location": "Paris"}}
```

Your code then gets the weather and sends a second request to `https://api.anthropic.com/v1/messages` containing the result:

```json
{"type": "tool_result", "tool_use_id": "toolu_abc123", "content": "72°F and sunny"}
```

That second request also repeats `tools`, the original question and Claude's assistant turn, with the `tool_result` block in a final `user` message.